Reorganizing how a specification is written is different from changing what the protocol does. In the Model Context Protocol (MCP), request payloads were written inline within each JSON-RPC method definition, which made them harder to read and prevented their reuse across methods. Pulling those payloads out into standalone, named schemas was a refactoring of the specification document, with protocol behavior staying as it was. This document-level restructuring is SEP-1319, "Decouple Request Payload from RPC Methods Definition", created on 2025-08-08 and now preserved with Final status as a historical record of the accepted design.